One customer bought through Amazon, another through Google's cloud, and a third wanted a direct Anthropic account. A vendor of fleet-maintenance software, planning its assistant in late June 2024, needed a single design that all three could run: one model, able to call the vendor's parts-lookup functions.

Two releases that year named the same three platforms. On May 30, 2024, tool use, the feature that lets Claude work with tools, came out of beta across the Claude API, Amazon Bedrock, and Vertex AI, with no beta header required. On June 20, 2024, Claude Sonnet 3.5 became available across the Claude API, Amazon Bedrock, and Vertex AI as well.

The vendor's planning table therefore showed the same two entries in each column: tool use out of beta since May 30, and Claude Sonnet 3.5 available since June 20.